Developers who prefer a source install of the command-line tool for Claude Platform need a Go toolchain at version 1.26.11 or newer. The finished executable ends up in the `bin` folder under the Go path, `$(go env GOPATH)/bin`, so a `PATH` that lacks this folder should be extended with `export PATH="$PATH:$(go env GOPATH)/bin"`. The command that installs the latest `ant` CLI this way is:

```bash
go install github.com/anthropics/anthropic-cli/v2/cmd/ant@latest
```